**`ClaudeAgentOptions` with an OAuth token (Python)**

`ClaudeAgentOptions` in the Python Claude Agent SDK accepts an `mcp_servers` dictionary in which each remote Model Context Protocol (MCP) server can have `headers`. An OAuth access token goes there as a bearer `Authorization` header. The SDK does not run the interactive OAuth flow, so `get_access_token_from_oauth_flow` below is a function that you write for your OAuth provider.

```python
access_token = await get_access_token_from_oauth_flow()

options = ClaudeAgentOptions(
    mcp_servers={
        "oauth-api": {
            "type": "http",
            "url": "https://api.example.com/mcp",
            "headers": {"Authorization": f"Bearer {access_token}"},
        }
    },
    allowed_tools=["mcp__oauth-api__*"],
)
```